**Does Claude for Small Business connect to the apps I already run my shop on? I'm on Shopify and Square, and my bookkeeping lives in Xero.**

Yes, all three are covered. Claude for Small Business, Anthropic's plugin for small business owners, added 27 new integrations, which are connections to tools that owners already use. Shopify, Square and Xero are among the 27, along with Gusto, Stripe and Zapier. Those six are the ones Anthropic named when it announced the update, so they are examples from the larger set of 27 rather than the complete list.